Beatriz maintains a travel agency's integration with Claude Code. One operation handles refunds, but its 9,000-character write-up opens with background on booking records, and the word "refund" first appears around character 7,000. Requests about refunds don't surface it.

The operation is a tool on a Model Context Protocol (MCP) server, and it is found through MCP tool search, which defers tool definitions until Claude needs them. A description loaded through tool search may run to 16,384 characters by default, so hers fits once loaded. Matching is stricter. When tool search compares Claude's query against a description, it reads only the part within the shorter limit, 4,096 characters by default (2,048 before Claude Code v2.1.296).

Beatriz should move the words Claude would search for, such as "refund," near the start of the description, along with any critical details.